An agent's configuration, in the Agent Skills architecture on Claude Platform, combines three parts. The first is the core system prompt. The second is the set of equipped Skills, for example bigquery, docx, nda-review, pdf, pptx and xlsx, each a package of instructions and resources that Claude uses when relevant. The third is the set of equipped MCP servers, which connect to remote MCP servers elsewhere on the internet.